A revenue operations analyst named Kofi drops his new customer-handoff chart onto a wide slide and sees two problems. The chart, which Claude created, runs from top to bottom and fits the slide poorly, and viewers cannot tell which team is responsible for which step.

Both are style changes that Claude can make on request. Claude can reorganize a flowchart's flow direction and apply color coding to separate different owners or stages. Kofi continues the conversation with a prompt that states the direction and assigns a color to each team:

```text
Can you reorganize this to flow left-to-right instead of top-to-bottom? Also use colors to distinguish different team owners—sales in blue, customer success in green, implementation in orange.
```

If he cared more about phases than ownership, he could ask Claude to color the chart by stage instead.